**Selecting read-only or other calls for a decision hook**

A Claude Code mod that wants only the calls that aren't read-only must check `e.isReadOnly` (Claude Code v2.1.304 or later) in the body of its `tool.check` hook, because putting `isReadOnly: false` in the matcher, the filter given to `on`, leaves the hook never running. Narrowing to read-only calls is the case a matcher can handle, as in this JavaScript registration that uses `isReadOnly: true`:

```javascript
on('tool.check', { tool: 'Bash', isReadOnly: true }, hook)
```